**I assumed repeating the delete would force Claude Code to drop a background session's worktree with unpushed commits. This time it says the worktree is also recorded by another finished session, and retrying does nothing. Why?**

Deleting again doesn't discard the worktree in this case. When Claude Code's message says that the worktree is also recorded by another finished session, a repeated delete leaves the worktree and its unpushed commits in place.

The way forward is to push the commits and then try deleting the session again, for example with `claude rm <id>`. The refusal began because Claude Code couldn't confirm those commits were saved elsewhere.